Nobody on the team behind a PHP bike-rental support chat remembers why their requests carry extra opt-in headers or go through the SDK's beta path. During a model upgrade, `/claude-api migrate` cleans this up. The subcommand belongs to the `claude-api` Agent Skill bundled with Claude Code. It removes beta headers that the target model doesn't require, for example `effort-2025-11-24`, `fine-grained-tool-streaming-2025-05-14` and `interleaved-thinking-2025-05-14`. It also switches calls back from `client.beta.messages.create()` to `client.messages.create()`, in the form each SDK language uses:

| Language | Before | After |
| --- | --- | --- |
| PHP | `$client->beta->messages->create()` | `$client->messages->create()` |
| Go | `client.Beta.Messages.New()` | `client.Messages.New()` |
| Java | `client.beta().messages().create()` | `client.messages().create()` |
| C# | `client.Beta.Messages.Create()` | `client.Messages.Create()` |

The bike-rental team sees the PHP change in the first row. The header cleanup depends on which model they migrate to, because it applies only to headers that the target model doesn't require.